**If the DCF lands at a much higher multiple than the peer group, does the financial-services DCF command just report the gap and move on?**

No. The discounted cash flow (DCF) command in the financial-analysis plugin of anthropics/financial-services tells Claude to look into the cause. During the cross-check step, Claude compares the EV/EBITDA multiple (enterprise value over EBITDA) implied by the DCF with the median of the comparable companies. The command illustrates a large gap this way: "If DCF implies 25x but peers trade at 12x, investigate why". The 25x and 12x figures are an example of a DCF-implied multiple sitting far from the peer median.